How many settings change when a Claude Sonnet 5.6 application in Microsoft Foundry moves between Hosted on Anthropic and Hosted on Azure? Sometimes one: the deployment name passed in `model`, with endpoint URL and authentication left alone. Sometimes three: that name, plus the endpoint and the credentials. The short list applies when the new deployment shares the old Foundry resource, and the longer list applies when you created a new Foundry resource for it.